**Q: Beginner here. I want to log what Claude returned, but the items in `response.content` don't all look alike. How do I read each one in Python?**

Branch on `block.type`, because each kind of content block keeps its data in different attributes. With thinking and tools enabled on Claude Sonnet 5.5 through the Anthropic Python SDK, read `block.thinking` for `thinking` blocks (the reasoning) and `block.text` for `text` blocks (the message to the user). For `tool_use` blocks (a requested tool call), read `block.name` and `block.input`.

```python
for block in response.content:
    if block.type == "thinking":
        print(block.thinking)
    elif block.type == "text":
        print(block.text)
    elif block.type == "tool_use":
        print(block.name, block.input)
```

To see text in `block.thinking`, request `thinking={"type": "adaptive", "display": "summarized"}`. The default display on Claude Sonnet 5.5 is `"omitted"`, which leaves that text empty.